**Idle compaction row missing from `/config`**

The **Idle compaction** row in Claude Code's `/config` menu, which toggles the summarizing of conversations you've stepped away from, can be absent even on v2.1.302 or later. Check two causes. First, managed settings, the `--settings` flag, or a project or local settings file may set `idleCompaction`, overriding your user settings; change the key in that place instead. Second, on a version before v2.1.314, idle compaction doesn't run where Claude Code can't fetch feature flags from Anthropic, so there is nothing to turn off.